**Trying MCP authorization on your own machine**

Testing a protected Model Context Protocol (MCP) server locally calls for an authorization server, and one can run on the same computer. An example is Keycloak, whose support for Client ID Metadata Documents (CIMD) and resource indicators is experimental. Both features turn on when it starts with `--features=cimd,resource-indicators`. The flag alone isn't sufficient: CIMD also needs a client policy, and the MCP server's URL has to be on that policy's resource indicator allow list.